**Q: Claude isn't showing up in Add Widget on my iPhone. Is the app broken?**

Check whether you've locked it with Face ID or Touch ID, because iOS hides widgets from apps that require either. Touch and hold the Claude icon and tap "Don't Require Face ID."

Two related problems have different causes. If Claude appears in the Add Widget list but there is no Widgets entry (the one for custom widgets that Claude makes), update to iOS 26.4 or iPadOS 26.4 or later and update the Claude app. If you see "This widget isn't available for this account," your plan doesn't include widgets. Custom widgets in Claude for iOS are in beta on Pro, Max, and Ultra.